Aisha's Claude Code settings select her team's general-purpose agent by default. Today she wants to spend one session with a custom agent a colleague built, and her habit so far has been to edit the settings file, work, and then edit it back. Twice she has forgotten the last step.

The `--agent` flag handles this at launch. It specifies the agent for the current session:

```bash
claude --agent my-custom-agent
```

The value she passes overrides the `agent` setting, so she doesn't need to touch her configuration at all. Note the singular spelling: `--agent` picks an agent for the session, while the separate `--agents` flag defines custom subagents from JSON.